**Getting Effort, autocompaction or Computer Use v5 in Go**

Go developers who want Computer Use v5, autocompaction, the Effort feature or the advanced tool use features can trace all of them to one release. Support for Claude Opus 4.5 landed at the same moment. That shared starting point in `anthropic-sdk-go`, the Anthropic Go SDK, was release 1.19.0, which came out on 2025-11-24.